A producer planning next quarter's ad schedule reads that Sett cut a week of work to just over an hour and wants to know what exactly shrank. Anthropic's case study gives the baseline. Before Sett put Claude in its agentic system, one playable ad, an interactive mini-game used to acquire players, took about a month of human planning, design, creative coding and iteration. The last-mile work for a single ad, the human effort left after AI does its part, was about one week. With Claude as the core model, Opus 4.5 in Sett's architecture, that week dropped to 75 minutes. People still QA and polish the output.